**We've always made plain workspace keys for the Claude API, not linked to anybody. That's still the standard approach for new projects, right?**

Not anymore. Workspace keys, which you get by choosing **Not linked** under **Linked account** in the Claude Console, are now legacy. Such a key acts as no one, works only in the workspace where it was created, and stops working when that workspace is archived.

For new integrations, create a personal key or a service account key. Both are tied to an identity, so they can't outlive the person or service account that owns them. A personal key fits a tool that only you run, while a service account key fits shared or unattended workloads.